Relying on whatever the platform does by default leaves a production harness unsure how Claude will treat edited history ahead of replayed thinking blocks. Change the model or the surface and the default can change with it. Two steps address this: choose the handling explicitly, and watch the results, meaning the mismatch entries or the 400 responses. The choice is made through `prefix_mismatch_behavior`, the field for preserved-thinking prefix mismatches, which production requests should set.